**Reply to an internal help request: five points about adopting Agent Skills**

*From the platform group to the document automation squad*

Thanks for the list. Agent Skills are modular capabilities that extend Claude with instructions and resources, and here is where each of your items stands.

**Generating Word and Excel files.** Look at Anthropic's pre-built Skills before writing your own. They handle common tasks for Word, Excel, PowerPoint, and PDF, and they are offered on the Claude API, claude.ai, and some cloud platforms.

**Reusing your `container.skills` setup in Managed Agents.** That field belongs to the Messages API. Managed Agents gives you two other options: attach skills through the agent's `skills` array, or mount a GitHub repository on the session and load them from there.

**Trying Fable or Mythos models.** Both families support Skills. The Fable IDs are `claude-fable-5`, `claude-fable-5-1`, and `claude-fable-5-2`. The Mythos IDs are `claude-mythos-preview`, `claude-mythos-5`, `claude-mythos-5-1`, and `claude-mythos-5-2`.

**Your Microsoft Foundry experiment.** Skills are stable on Foundry, with two limits. Only deployments hosted on Anthropic qualify, and this call is not supported:

```
GET /v1/skills/{skill_id}/versions/{version}/content
```

That is the endpoint for downloading a skill version, so tooling that relies on it won't carry over to Foundry.

**The retention line in your draft wiki page.** The draft says that a stable feature is covered by zero data retention (ZDR). Please correct it, because status and ZDR eligibility are separate matters. Agent Skills are stable and not ZDR-eligible, and Skill data is retained according to standard policy.